Marketplace admin pre-approval is a requirement that some Zoom accounts place on apps, according to the zoom-oauth skill in the partner-built Zoom plugin (GitHub repository anthropics/knowledge-work-plugins). On those accounts, an admin must pre-approve an app before users can authorize it. A user who wants the app can request pre-approval from their admin. The skill adds a related condition for account-level apps, meaning apps with admin scopes: they require appropriate role permissions.